**Worked example: a pilot group on a Claude Desktop 3P deployment**

An administrator runs a third-party (3P) pilot on Claude Desktop v1.37937.0 (2026-08-25) and collects three reports.

*Report 1: estimates ignore the multiplier.* The administrator had turned on `inferenceModelPricingEnabled`, which is off by default and adds an estimated cost beside token counts on the Usage page, and had set `inferenceModelPricingMultiplier` to 0.8. Usage worth $50 at Anthropic list price should have been shown as $40, yet the page showed $50. The version was the cause: in 1.37937.0 estimates used list price, and both the multiplier (a number between 0 and 1) and the per-model rates in `inferenceModelPricing` took effect from 1.37937.1. The administrator updated the pilot to v1.37937.1, released the same day, which also moved the bundled Claude Code CLI to 2.1.246.

*Report 2: web page fetches fail in Code sessions.* The office network blocked api.anthropic.com, which Code sessions contacted before fetching a page. Version 1.37937.0 had added `skipWebFetchPreflight` for this case. It is off unless enabled, so the administrator enabled it and the sessions no longer made that contact.

*Report 3: a slow MCP tool stops after three minutes.* A Model Context Protocol (MCP) tool call needed about four minutes. The `mcpToolTimeoutSec` key, also new in that release, defaults to 180 seconds. Setting it to 300 gave the call five minutes before it would time out.